**The cost of reading CloudWatch logs by hand**

A message like "The provided model identifier is invalid" is cryptic, and it can sit deep inside a large volume of log output. Finding it by hand means searching CloudWatch, after which someone still has to interpret the error details and stack traces, figure out why production differs from development, write a fix and redeploy. That slow, traditional approach is the one the Claude with Amazon Bedrock course swaps for automated debugging with Claude.